**We're multi-tenant. When an assertion arrives from Claude, how do I work out which customer it belongs to?**

Resolve it to exactly one workspace, meaning one customer tenant in your product, before you run any validation checks. This applies to Enterprise Managed Auth for Claude connectors (Team and Enterprise plans), where the identity assertion is the signed JWT posted to your token endpoint.

If your authorization server uses tenant IDs and the assertion includes the `aud_tenant` claim, take the workspace that claim names. In any other case, take the workspace that registered the assertion's `iss` value as a trusted issuer. On that second path the match has to be unique: reject the assertion when no workspace registered that `iss`, and also when more than one did.